**Filling the `schema` key from an existing model**

The `schema` key of the Claude Agent SDK's structured output option (`output_format` in Python, `outputFormat` in TypeScript) expects a JSON Schema object, so a Pydantic model or Zod schema is converted before it goes there. One call does the conversion in each language. A Python Pydantic model generates its JSON Schema with `.model_json_schema()`, and a TypeScript Zod schema is converted with `z.toJSONSchema(schema, { target: "draft-7" })`.

```python
from pydantic import BaseModel
from claude_agent_sdk import ClaudeAgentOptions


class Step(BaseModel):
    step_number: int
    description: str


options = ClaudeAgentOptions(
    output_format={"type": "json_schema", "schema": Step.model_json_schema()}
)
```

```typescript
import { z } from "zod";

const Step = z.object({ step_number: z.number(), description: z.string() });
const schema = z.toJSONSchema(Step, { target: "draft-7" });
```